**Code Review for Claude Code: availability**

Code Review for Claude Code, the feature that analyzes GitHub pull requests and comments on the lines where it finds issues, is available on Team and Enterprise plans. One exclusion applies on top of the plan requirement: the feature isn't available for organizations with zero data retention enabled. An Enterprise organization that has that setting on therefore can't use Code Review.